**Claude as a research partner for genomic data analysis**

Claude can serve as a research partner for genomic data analysis. It analyzes gene expression data to identify patterns and helps a researcher form testable hypotheses about biological mechanisms. The work is divided by strength: Claude takes on the computational bioinformatics and the synthesis of scientific literature, and the researcher contributes domain expertise. Combining Claude's ability to process large datasets and search the literature with that expertise shortens the path from raw data to validated hypotheses to a fraction of the time that manual work would take.